Span delivery retries in the Claude API cover these failures when it sends OpenTelemetry data to a destination (an OTLP endpoint): a timeout, a connection failure, a TLS failure, a DNS failure, an invalid address, and a `408`, `429` or `5xx` response. The API tries again later, and only a limited number of times. Failures outside this list get no retry.